**`subscriptions/listen`: several subscriptions at once (MCP SEP-2575)**

`subscriptions/listen` is the RPC that SEP-2575, "Make MCP Stateless", introduced into the Model Context Protocol (MCP) so that a client can open a long-lived channel for notifications. A client MAY keep several of these subscriptions active concurrently, for example one for tools-list changes and a second for resource updates. Each one is identified by the JSON-RPC request ID of the `SubscriptionsListenRequest` that opened it. SEP-2575 is a Final Standards Track proposal created 2025-06-18. It is preserved as a historical record, and the current MCP specification holds the authoritative requirements.